**Are Claude Code permissions only about shell commands? And can a deny rule switch off any tool at all?**

They cover much more than the shell. Permissions decide which tools Claude Code can use and which files or domains it can access, and they apply to Bash, Read, Edit, WebFetch, MCP and other tools. That reach is wider than sandboxing, which restricts the filesystem and network access of shell commands at the OS level. The two features work together.

On your second question, one tool is special. Neither a deny rule nor an ask rule can block `EndConversation` as long as any other tool remains, so don't expect a rule against it to take effect in that situation.